**How does paging work when I list a Claude plugin's versions? I expected page numbers but `page=2` doesn't look like what the API wants.**

Paging on List Plugin Versions in Anthropic's Plugins API (Claude Enterprise organizations only) uses tokens. Each response has two top-level fields: `data`, an array of `BetaPluginVersion` objects, and `next_page`, which is a string or null. To fetch the following page, copy the `next_page` string into the optional `page` query parameter of your next request:

```bash
curl "https://api.anthropic.com/v1/organizations/plugins/$PLUGIN_ID/versions?page=page_MjAyNi0wOS0xNlQxNDowNTowOVo" \
    -H 'anthropic-version: 2026-10-21' \
    -H "Authorization: Bearer $ANTHROPIC_API_KEY"
```

Leave `page` out on the first request. The parameter has a maximum length of 2048.